Daniel has been told to plan how several departments will start using AI, and he has a blank page. He wants a real rollout plan with a small number of parts.

Quantium's implementation of Claude, described in Anthropic's case study, had four:

1. Clear vision and expectation. The standard was "every person, every day, powered by AI," and leaders actively demonstrated useful AI applications.
2. Practical guardrails. Guidelines were written to enable AI use rather than restrict it.
3. Skills development. A capability program combined hands-on practice with educational programs and tutorials.
4. Use case development. Each business unit was encouraged to build specific AI applications for its core workflows and to experiment within its own domain.

The case study characterizes the whole approach as practical, centered on clear guidelines and hands-on training.